Accepting cookies, agreeing to terms of service and executing financial transactions all call for affirmative consent, so when Claude is operating a computer, a human should be asked to confirm them. The same suggestion covers any decision that may have meaningful real-world consequences. Developers who ship computer use, a beta feature, in a product are also asked to tell end users about the relevant risks and get their consent first. This guidance appears in the caution notice of the Anthropic Computer Use Demo README in anthropics/claude-quickstarts.